After several acquisitions, a fitness-app holding company wants Claude in Slack to work with code from every subsidiary, and the architect needs to know the ceilings before planning.

In the Claude Tag API (beta, Claude Enterprise organizations only), repository access lives in a Bundle, which is attached to Slack channels or workspaces. One Bundle can hold access in up to 32 GitHub organizations and personal accounts. Inside each one, the caps are 5,000 individually named repositories with write access and 5,000 read-only repositories.

The API enforces these numbers only when a repository update adds an entry, and going over produces `400` with `repository_limit_exceeded`. The totals include access that Get Bundle Repositories doesn't show, such as a personal account's repositories or a disconnected GitHub organization. A count taken from the returned lists can therefore be lower than the count the API uses.